**I updated a Managed Agents session mid-turn. The `session.updated` event had just one field in it, and the agent didn't seem to pick up the change. Did the update half fail?**

Both observations match how Claude Managed Agents (beta) works. The `session.updated` event lists only the fields that changed, so a single-field change yields a single field. It is not a full copy of the session, and a client that caches session state should merge it in instead of overwriting everything. The event is emitted when an update request changes one field or more.

The delay is also normal. Session updates take effect on the next turn, so look for the new settings there and not in the turn already in progress.